Prompt caching on the Claude API covers more than the tools, system prompt and messages that a developer writes. The thinking settings and the effort level belong to the prompt as well, so a different value for them changes what's cached. How much is lost varies with the setting and the model. For planning, treat a change to the thinking type (`thinking.type`), the budget (`budget_tokens`) or the top-level effort as invalidating the whole cache.